Every question typed into a board-game companion app goes to Claude with the game's full rulebook PDF attached again, and the developer is tired of shipping identical bytes all day. She also plans to try several Claude models and wants a fix that survives the switch.

The Files API suits this. She uploads the rulebook once, receives a `file_id`, and names that ID in a `document` block of each Messages API request. With the Messages API, the Files API is available on all models on the Claude API, Claude Platform on AWS, and Claude Models on Google Cloud (Anthropic managed), so her choice among those three platforms doesn't narrow the model list. The model still has to support the file type, so she checks PDF support for each candidate. Uploading is free, and the rulebook's content is priced as input tokens when a request uses it.